# Worked Example: Caching a Support Queue on the Claude API

A team runs a support agent in which every ticket is its own conversation, and all tickets share a 10,000-token static system prompt. Within a ticket, quick tool turns alternate with waits for the customer.

**Placement.** The team began with top-level automatic prompt caching alone, which amortizes cost only inside one conversation. Many independent conversations sharing a prefix call for an explicit `cache_control` breakpoint, as do prefix layers that change at different rates. The team adds one on the system prompt and keeps automatic caching for each ticket's growing tail, which is the robust arrangement for agent loops. A comparable change in Anthropic's cookbook roughly halved cost per task on a queue of independent tasks, a directional figure that the team still has to validate.

**Write cost.** For 10,000 tokens, in units of base input tokens:

- default duration at 1.25x: 12,500
- 1-hour duration at 2x: 20,000

The extra 7,500 units come back only through avoided misses.

**Gaps.** The team logs intervals from request start to request start, since generation time uses up the cache's time to live. The mean is misleading here, so the team sorts the gaps into groups:

- Long waits under an hour for a human reply are the case that the 1-hour duration is designed for.
- Overnight silences exceed an hour, and for these the longer duration costs more than the default.
- Pauses well short of an hour might be covered more cheaply by a keep-alive request with `max_tokens: 0`, especially on a model with cheap cache reads.

The final choice depends on the size of each group and on this model's read rate from the Pricing page.